**How do I delete one metadata key on a Claude API user profile? I left it out of my update, assuming the map gets replaced, but it's still there.**

The map is merged, not replaced. On the Update User Profile endpoint (`POST /v1/user_profiles/{user_profile_id}`), the `metadata` pairs you send are merged into what's stored. Keys you provide overwrite their existing values, and keys you don't provide are left unchanged, which is why yours survived.

To remove a key, set its value to an empty string. This body overwrites `team` and removes `region`, two keys of your own choosing:

```json
{"metadata": {"team": "support", "region": ""}}
```

Any other stored keys are untouched by this request.